**How do I get Claude Code onto my Windows laptop? My coworker's install command uses curl and bash, and I'm in PowerShell.**

Your coworker's command is the one for macOS, Linux and WSL. On Windows in PowerShell, you install Claude Code with this one instead:

```powershell
irm https://claude.ai/install.ps1 | iex
```

For comparison, the macOS / Linux / WSL version is:

```bash
curl -fsSL https://claude.ai/install.sh | bash
```

Run the command that matches your operating system. Once it finishes, type `claude` in the terminal to start Claude Code. If your company uses Claude Enterprise, you'll then sign in through your organization's single sign-on so that Claude Code connects to your enterprise account.